After a semester of group projects, a university lab manager faces a pile of old boards in Zoom. She needs to see what exists, open one to check it, correct the details attached to another, and remove a few that are finished, ideally from her Claude conversation.

Zoom Whiteboard for Claude has four tools for whiteboards that already exist, one for each step of her cleanup. `list_whiteboards` shows the boards. `get_a_whiteboard` retrieves a single one. `update_a_whiteboard_metadata` changes a board's metadata, the information describing the whiteboard. `delete_a_whiteboard` removes a board. The plugin lists or retrieves existing whiteboards on demand, so she can start by asking for the list and then decide which boards to open, update or delete.